# Timeline: what Claude Desktop users noticed from 17 to 22 September 2026

Claude Desktop groups its changes by area: General, Code (the Code tab), Cowork, and 3P, which stands for third-party deployments. A change in one area does not always reach the others, and this week showed it.

**17 September, v2.2553.0.** People in third-party deployments got a new Customize. It became a page of its own, and its Skills, Plugins and Connectors lists were redesigned with search, an Add menu and one page per item. These lists took over from the tables that used to be in Settings. Memory moved under Settings at the same time.

**21 September, v2.2553.13.** The general change was support for Claude Opus 5.5. In the Code tab, `AGENTS.md` became a source of project instructions: when a folder has no `CLAUDE.md`, Claude reads `AGENTS.md`. Third-party deployments were not yet included in the `AGENTS.md` change. The release bundled Claude Code 2.1.280 and had no user-facing changes specific to Cowork or 3P.

**22 September, v2.7032.0.** Cowork began to show the health-data consent dialog and the Microsoft 365 work-account notice ahead of adding a connector. The change covered two entry points, a chat suggestion and the suggested-connectors card.

A developer outside a third-party deployment whose repository holds only `AGENTS.md` therefore needed v2.2553.13 for the Code tab to pick up its instructions, the same version that first supported Claude Opus 5.5.